An analyst who wants to price a bond, study a yield curve, assess an FX (foreign exchange) carry trade, value an option or assemble a macro dashboard from LSEG financial data and analytics can find a plugin for those jobs on GitHub. It sits among the partner-built plugins of Anthropic's anthropics/financial-services repository, under `plugins/partner-built/lseg`, and its name is the LSEG Financial Analytics Plugin.